**`ready for work` (MCP SDK status label)**

`ready for work` is a status label in Model Context Protocol (MCP) SDK repositories. It says that an issue has enough information for someone to start working on it. The label is one of five exact status names that every MCP SDK repository must use, and an issue receives one of them. By contrast, `needs repro` marks an issue that lacks the information required to reproduce it.